Five minutes or one hour are the two prompt cache lifetimes you can pick for the requests Claude Code makes outside the main conversation, such as those from subagents, workflows, and background work. The one-hour option costs more per cache write, because the API charges a higher rate for it. From v2.1.242, the choice is made by setting `CLAUDE_CODE_SUBAGENT_PROMPT_CACHE_TTL` to `5m` or `1h`, and no other value is accepted.

```json
{
  "env": {
    "CLAUDE_CODE_SUBAGENT_PROMPT_CACHE_TTL": "5m"
  }
}
```